During review of a pull request for a veterinary clinic's appointment-follow-up agent, built on Claude Managed Agents, a teammate suggests counting a turn as declined only when two fields confirm each other, to avoid false alarms.

That rule would miss real refusals. Claude Managed Agents marks a refused turn through `stop_reason.type`, through `stop_details.type`, or through both, and either can be the sole indication. The correct test joins them with OR. In Python, given the two values from a `session.status_idle` event parsed as JSON:

```python
def turn_was_refused(stop_reason, stop_details):
    by_reason = stop_reason["type"] == "refusal"
    by_details = stop_details is not None and stop_details["type"] == "refusal"
    return by_reason or by_details
```

The `is not None` guard is there because `stop_details` is `null` on each turn that wasn't refused. Agreement between the two fields isn't required, so the clinic's code shouldn't wait for it.